A platform engineer has been asked to sketch how her company might let many coding agents work at once. She needs a design in which each agent can check its result in a real browser before a person reviews it.

Cursor's cloud agents offer one example. Cursor gave each agent its own isolated virtual machine (VM). With that machine, an agent can write code, spin up browsers and test its own changes, and the agents deliver merge-ready pull requests (PRs) in parallel. The reasoning appears in the description of Alexi Robbins's Code with Claude session on the subject: agents running locally compete for the developer's machine resources, can't verify their own work, and bottleneck at one or two tasks at a time. For her sketch, the core of Cursor's approach is one isolated VM per agent.